`alwaysLoad` MCP (Model Context Protocol) servers got an improvement in Claude Code 2.1.269, released on September 11, 2026, for first-party sessions that have telemetry disabled. If such a server finished connecting in the middle of a conversation, it became usable on the next turn. No tool-search round trip was needed to reach it.